Dmitri looked after the Linux workstations in a computational chemistry group. A student ran a long analysis, yet the monitoring agent showed no matching processes under the app in its process tree, and Dmitri suspected a broken agent.

What he saw fits the design of the Claude Science desktop app on Linux. The app runs analysis code in a local sandbox, and on Linux the sandboxed processes run inside a separate PID (process ID) namespace with an isolated process view. Host-level endpoint detection and response (EDR) tools therefore won't see them as ordinary children of the app. A Mac behaves differently, because there the same processes are ordinary child processes that EDR can see. The standalone app has since closed, with access ending on December 16, 2026 (January 8, 2027 for Enterprise), and Claude Science is now in Claude.